The credential that keeps a museum's collection search connected to Claude is close to expiring. An Owner opens claude.ai to create a replacement and sees **Creating tunnel tokens is turned off for this organization**.

The collection search runs behind an MCP tunnel in Claude Enterprise. The tunnel's two token types, connect tokens and setup tokens, follow the organization's setting for allowing new API keys. While that setting blocks new keys, neither token type can be created. The fix is to ask the Anthropic account team how to allow new API keys.

Nothing breaks at the moment the message appears, because existing tokens keep working until they expire. That makes the expiry date the deadline: the museum should contact the account team before the current connect token expires.